**Customized deployments of self-hosted Claude Managed Agents**

Customized deployments need extra steps while you prepare a self-hosted Claude Managed Agents upgrade, and what triggers them depends on the platform. On Kubernetes, there are four triggers: the egress gateway, your own sandbox image, the Files API, and a separate database role for migrations (database schema changes). On Docker Compose, there are two: agent identity and a separate database role for migrations. Using any one of them is enough.